Absence from your list is what identifies the old certificate authority (CA) after an MCP tunnel in Claude Enterprise moves to a CA that setup added. You list the CAs that the tunnel's installs use, including stopped installs, and an Owner compares the list with the unrevoked entries under **Certificates**, revoking the one that isn't listed. Do this at the end of the switch and only after a passing tool call test, because an install still on a revoked CA fails requests at once. The procedure is called "Revoke an unused certificate".